**29-day retention and refused batches**

A 29-day retention period applies to the Claude API feature that processes requests asynchronously in batches. That storage requirement puts it outside HIPAA readiness and outside both zero data retention arrangements, Legacy and Enterprise Frontier Safeguards (EFS, in beta). Some organizations that use EFS ZDR, or that have Anthropic Human Review turned off, find that new batches are refused outright. The feature is the Batch API, served at `/v1/messages/batches`.